**Our organization set up PR Steward. I assumed typing /steward in Claude Code is just how I call that agent. Is that right?**

No, the two are separate despite the similar names. PR Steward is an agent that an organization sets up. `/steward` is a Claude Code command that you type in your own session to start a watch, meaning Claude's ongoing work on your open pull request, without a review first.

They do interact. Look at your pull request's labels before you type `/steward`: if it carries a PR Steward label, take over from PR Steward first, and start the watch after that. A watch that's running also ends if PR Steward labels the pull request.